**I'm brand new to all this and a friend mentioned Chatamatic. If I run one of its campaigns and somebody comments my keyword, I still have to send them the freebie myself, right?**

No, Chatamatic does the sending. Its listing on the Claude marketplace describes a comment-to-DM campaign this way: "when someone comments or messages a keyword, Chatamatic sends them your link, freebie or lead magnet." The trigger can therefore be either a comment or a message that uses the keyword, and the person who wrote it is the one who receives your item. You set up such campaigns from your AI with the Chatamatic plugin, which covers Instagram, Facebook, Threads, LinkedIn and WhatsApp.